A complete log of the server tool calls in a conversation, meaning the web searches, web fetches and code executions run by Anthropic, can be read from the session's transcript. In a Swift app built on the beta Claude for Foundation Models package (OS 27 betas), every call appears as a `ClaudeServerToolActivity`. A web search's `query` is found in the activity's `content`, joined by the search results after they arrive. The property holding them all is `session.transcript.claudeServerToolActivities`.